**Working with Zoom CRC room templates**

Building a new room template for Zoom's Conference Room Connector (CRC) requires `crc:write:rooms_template`, where "rooms" is plural even for one template. An existing template is fetched with `crc:read:rooms_template`, changed with `crc:update:rooms_template` and removed with `crc:delete:rooms_template`, while the full set is listed with `crc:read:list_rooms_templates`. All five end in either `:admin` or `:master`. They form the Room Template table in the Zoom plugin's `granular-scopes.md` file.